**How an MCP server suggests a cache lifetime**

To tell a client how long it MAY keep a response before fetching again, a Model Context Protocol server includes a number of milliseconds, 0 or greater, in the result. A value of 60000, for example, suggests one minute. The number works as a hint, much as HTTP `Cache-Control` `max-age` does. The field carrying it is `ttlMs`, specified by SEP-2549, a Final proposal created on 2026-04-09 that preserves the design as accepted and omits later protocol changes.